Hannah, a student building her first Model Context Protocol (MCP) client, subscribed to a file and got a change message, but the message held no new text. She assumes the server is broken.

The server is behaving correctly. In the resources message flow of MCP specification 2026-07-28, the exchange runs in this order:

1. `resources/list` returns the list of resources.
2. `resources/templates/list` returns the resource templates.
3. `resources/read` returns a resource's contents.
4. `subscriptions/listen` with `resourceSubscriptions` subscribes to changes, and the server confirms with `notifications/subscriptions/acknowledged`.
5. The server sends `notifications/resources/updated` when a watched resource changes.
6. The client sends `resources/read` again and receives the updated contents.

Hannah's client is missing the last step. Once the update notification arrives, it needs a fresh `resources/read` call for that resource.